To have the Claude SDK retry a refusal on another model, a developer sends the request through a beta Messages method. Python code calls `client.beta.messages.create`, or `client.beta.messages.stream` when streaming. Those beta methods are the calls handled by the middleware of client-side fallback, a feature that is itself in beta.

```python
from anthropic import Anthropic, BetaRefusalFallbackMiddleware

client = Anthropic(
    middleware=[BetaRefusalFallbackMiddleware([{"model": "claude-opus-4-8"}])],
)

with client.beta.messages.stream(
    model="claude-opus-5-5",
    max_tokens=1024,
    messages=[{"role": "user", "content": "How do I prevent buffer overflows in C?"}],
) as stream:
    response = stream.get_final_message()
```